**Handover memo to the next owner of our Claude Compliance API settings**

You are inheriting one control that deserves more care than its size suggests. The **Compliance API** toggle that enabled the feature during setup is also the way to disable it.

Its off position costs data that nobody can restore. Two things go uncaptured for as long as the Compliance API is off. The first is new activity in the Activity Feed, the log of organization-wide events. The second, which applies to Claude Enterprise organizations like ours, is the content of local session transcripts. Switching the toggle back on does not fill either gap, because activity and transcripts missed during that stretch can't be recovered later.

You should also know how our organizations differ. Our Claude Enterprise tenant has a parent organization, which centralizes identity, SSO, and SCIM, and linked organizations beneath it that run the workloads. One of those is a Claude Console organization with Enterprise Frontier Safeguards (EFS). Its admins can't turn off the Compliance API themselves, since Safety Cases and Access Transparency both need it. On its Compliance page in the Claude Console, the toggle appears locked on. The parent can't switch it off from above either: when a parent organization turns the Compliance API off, it remains on for linked Claude Console organizations with EFS.

Should you ever need the Compliance API off somewhere and find that you can't do it, take the question to our Anthropic account team or to Anthropic support at https://support.claude.com.